**Q: I assumed Claude Haiku 5.5 could only be called through Anthropic's own API. Can I reach it from a cloud provider?**

Yes. Claude Haiku 5.5 is offered on seven platforms, and the model ID differs only on the two Amazon Bedrock options:

| Platform | Model ID |
| :---- | :---- |
| Claude API | `claude-haiku-5-5` |
| Amazon Bedrock | `anthropic.claude-haiku-5-5` |
| Amazon Bedrock (bedrock-runtime) | `global.anthropic.claude-haiku-5-5` |
| Claude Models on Google Cloud (Google managed) | `claude-haiku-5-5` |
| Microsoft Foundry | `claude-haiku-5-5` |
| Claude Platform on AWS | `claude-haiku-5-5` |
| Claude Models on Google Cloud (Anthropic managed) | `claude-haiku-5-5` |

Google Cloud appears twice because there's a Google managed offering and an Anthropic managed one. Claude Platform on AWS is listed separately from Amazon Bedrock and uses the plain ID.